**Can I copy the EFS bucket Terraform out of the docs and run it?**

No. The published copy of `customer-bucket-setup.tf` for Enterprise Frontier Safeguards (EFS) on Claude Platform is there so that you can read it and review the role policies. It contains this placeholder:

```hcl
anthropic_aws_organization_id = "o-xxxxxxxxxx"
```

That value stands in for Anthropic's real AWS organization ID, so the copy must not be deployed. Run only the file that the Claude Console gives you.

The readable copy does show what gets created in your AWS account: a single Amazon S3 bucket that holds retained data, transcripts and review files, a KMS key that encrypts the bucket, and seven IAM roles through which Anthropic works with it.